**My Python `mcp_client` hands back three kinds of things: tools, prompt messages and resources. Which Anthropic function goes with which?**

Four functions cover them, all in the module `anthropic.lib.tools.mcp` of the Anthropic Python SDK. They come with the `mcp` extra (`pip install "anthropic[mcp]"`), which requires Python 3.10 or later.

```python
from anthropic.lib.tools.mcp import (
    async_mcp_tool,
    mcp_message,
    mcp_resource_to_content,
    mcp_resource_to_file,
)
```

For a Model Context Protocol (MCP) tool, call `async_mcp_tool(tool, mcp_client)` and pass the result to `client.beta.messages.tool_runner()`, the beta tool runner that executes tools automatically. For a prompt message, `mcp_message(message)` returns it in Claude API message format. A resource has two options: `mcp_resource_to_content(resource)` gives a content block to include in a message, and `mcp_resource_to_file(resource)` gives a file object for upload.